`provider = anthropic.admin` goes on each organization resource and data source when one configuration for Anthropic's beta Terraform provider also manages Managed Agents resources on the Claude API. The pattern applies when the workspace already exists. The setting refers to a second provider block whose `profile` names the organization-level profile. At a terminal the unaliased block uses the active `ant` CLI profile, which must be the workspace login.

```hcl
provider "anthropic" {
  organization_id = var.organization_id
}

provider "anthropic" {
  alias           = "admin"
  organization_id = var.organization_id
  profile         = "admin"
}
```